Nothing gets destroyed when a plan of the Anthropic Terraform provider fails because it would destroy a protected resource, such as an `anthropic_workspace`. That failure occurs if `terraform destroy` would remove the resource or if its block was deleted. A plan also fails when it includes a configuration change that replaces the resource. The argument behind all three failures is `deletion_protection`. Terraform-forced replacements (`-replace`, `replace_triggered_by`, tainting) can get through the plan and fail at apply instead.